**Environment inspection in complex workflows**

Environment inspection, which lets Claude observe the results of its actions, becomes especially valuable when an agent's workflow is complex. Consider a Claude agent that creates videos and posts them to social media. It might need to generate video content using various tools, verify the output's quality and timing, check that audio and visual elements align correctly, and confirm that posting to the social platforms succeeded. Three of those four tasks are checks on work the agent has already done.